# True or false: tools and approvals in Claude Managed Agents

Test these five statements about moving from the Claude Agent SDK to Claude Managed Agents (beta).

**1. The two products use unrelated concepts.**
False. Both are built around agents, tools, and sessions. They differ in location: you operate the process that runs the Agent SDK, whereas Anthropic's infrastructure runs Managed Agents. Migration is mostly a mapping from SDK configuration objects to API-side equivalents.

**2. After migration, built-in tools still work on my machine's files.**
False. That describes the Agent SDK, whose built-in tools run in your process against your filesystem. In Managed Agents, `{"type": "agent_toolset_20260401"}` supplies the same tools, and they operate inside the session sandbox on `/workspace`.

**3. My own tool functions keep running in my process.**
True. A function defined with `@tool` in Python or `tool()` in TypeScript is declared on the agent as `{"type": "custom", ...}`, and its code stays with you.

**4. The platform invokes those functions for me, as the SDK did.**
False. Automatic dispatch was an SDK feature. Your client now reads each `agent.custom_tool_use` event, runs the function, and sends back `user.custom_tool_result` explicitly.

**5. Approval rules are set tool by tool.**
True. `permission_mode` and `can_use_tool` (TypeScript: `permissionMode` and `canUseTool`) give way to a per-tool `permission_policy`, written `permissionPolicy` in Java and PHP and `PermissionPolicy` in C# and Go. Its values are `always_allow`, `always_ask`, and `auto`. A call that pauses for approval is answered with a `user.tool_confirmation` event from your client. Under `auto`, the server evaluates each call, and a call that it evaluates as safe runs without reaching your client.